Hana bakes custom wedding cakes and has run the same Instagram ad since spring. She wants fresh wording, including a version for short vertical videos, and a written brief to hand to the friend who films for her.

A skill named `facebook-ads-creative-copy` handles this kind of writing. It is included in Facebook Ads Optimizer - Automations.app, a plugin in the Claude marketplace. Its listing says the skill drafts evidence-based Facebook and Instagram ads, along with primary text (the main body copy of an ad), headlines, descriptions and briefs. The listing names its intended uses as Meta ads, Reels, Stories and creative iterations.

For Hana, that means drafts of new primary text, headlines and descriptions as an iteration on her old ad, versions for Reels and Stories, and a brief for her friend to film from.